**Why a Code session may not start through a corporate launcher**

A corporate launcher is an organization's own program for starting Claude Code. Claude Desktop on 3P can route its Code sessions through that launcher when `claudeCodeProcessWrapperEnabled` is `true` in Claude Desktop's configuration and Claude Code's managed settings name the launcher. This applies to macOS and Linux devices and to macOS and Linux hosts over SSH. Sessions on a Windows device itself, in WSL, and on a Windows host over SSH start without a launcher.

Once a launcher is named, the session depends on it. If Claude Desktop can't use the launcher, the Code session doesn't start. A missing credential looks different: the session starts, and each reply then fails with a message that Claude Code has no working credentials.

Three groups of causes are the ones to check, though others are possible.

The first is the launcher file or value. The file may be missing, or it may exist without being executable. Separately, the value that names the launcher, set with `processWrapper` or with `CLAUDE_CODE_PROCESS_WRAPPER` in the `env` block, may not follow Claude Code's launcher value format.

The second is the version of Claude Code that the launcher runs, which Claude Desktop has to accept.

The third arises only when the session runs on an SSH host, where checks on the host can also keep it from starting. Two matters come up there: the version check that the launcher must pass on the host, and a launcher that runs its own copy of Claude Code instead of the engine at the path that Claude Desktop passes.